**Checking code in a rarely used language without being blocked**

An engineer wants a second look at a program written in a language few people use, and asks Claude Fable 5.1, "Does this program compile without errors?" That request combines two conditions that make a mistaken block by the safety classifiers more likely: compile-check phrasing and a lesser-known language. The better version asks "Are there any bugs in this program?" and comes with an explanation of the language and its workings, such as its documentation. Both changes reduce false positives, which appear as `stop_reason: "refusal"`.